# The anatomy of a Message Batch result line

When the Claude API returns the results of a Message Batch, it sends a `.jsonl` file. The type `MessageBatchIndividualResponse` describes one line of that file. It does not describe the response as a whole, which is a sequence of such objects. The object has two fields: `custom_id`, a string that identifies the request, and `result`, a value of type `MessageBatchResult`.

The `result` field records what happened to the request. If processing was successful, it contains a Message output. If processing failed, it contains an error response. If processing was never attempted, it gives the reason, such as cancellation or expiration.

These outcomes are spread over four variants, distinguished by their `type`:

| `type` | Object |
|---|---|
| `"succeeded"` | `MessageBatchSucceededResult` |
| `"errored"` | `MessageBatchErroredResult` |
| `"canceled"` | `MessageBatchCanceledResult` |
| `"expired"` | `MessageBatchExpiredResult` |

A succeeded result places its output in a field named `message`, which holds a `Message` object. Code that wants the output of a request therefore reads `result.message`, after confirming that `result.type` is `"succeeded"`.

The canceled and expired variants are the smallest of the four. Each consists of a `type` field and nothing else, because the type alone states why the request was not processed. A complete line for a canceled request looks like this:

```json
{"custom_id": "request-7", "result": {"type": "canceled"}}
```

Since these two variants have no `message` or `error` field, a parser should check `type` before it reads anything else from `result`.